New interface code for the assistant-ui × Claude Managed Agents quickstart belongs in `components/tool-uis/` or `app/`. Four other paths should not be hand-edited, because they hold components copied in from assistant-ui. When those need to change, the project's CLAUDE.md says to regenerate them, and the command that adds them is:

```
npx assistant-ui add ...
```

The copy-in paths are `components/assistant-ui/`, `components/ui/`, `hooks/` and `lib/utils.ts`.